**Optional headers of Get Deployment Run**

Get Deployment Run, the beta Claude API endpoint that fetches a Managed Agents deployment run with `GET /v1/deployment_runs/{deployment_run_id}`, defines three headers, and all of them are marked optional:

- `anthropic-version` is a string.
- `anthropic-beta` is an array of AnthropicBeta values.
- `anthropic-workspace-id` is a string.

A deployment run is the record of a single deployment execution.